Each `mcp-proxy` log needs its own check when a Claude Enterprise MCP tunnel runs on several clusters or hosts. `mcp-proxy` is the tunnel stack's proxy, and it writes `request completed` lines for requests to your MCP servers. Read the log on every cluster or host, and repeat the test tool call until each shows a new line. The exception is a procedure that names the install to test, in which case you test that install.